**Per-model beta lists can break a credited retry**

Code that picks beta headers from a table keyed by model name conflicts with one Claude Platform feature. A retry that redeems a refusal's credit on a second model must carry the betas that the refused request carried, with nothing added or removed for the new model. This is the beta-matching rule of fallback credit (beta). It has three exemptions:

- The `fallback-credit` and `server-side-fallback` betas, provided one is on the retry.
- `fast-mode-2026-02-01` on the Claude API. Claude Models on Google Cloud (Google managed) requires a retry without it.
- `thinking-binding-controls-2026-08-01`, but not on Amazon Bedrock or Google managed.